# Worked example: re-estimating token usage from Claude Haiku 4.5 to Claude Sonnet 5.6

A product-catalog service calls the Claude Messages API with Claude Haiku 4.5. Each conversation has a reusable instruction prompt of 2,000 tokens, one 2,000×1,500 photo and about 10,000 tokens of text, all counted on Claude Haiku 4.5. The team wants an estimate for Claude Sonnet 5.6.

**Text.** Claude Sonnet 5.6's tokenizer yields roughly 30 percent more tokens than Claude Haiku 4.5's for identical text, with the exact figure depending on content. The 10,000 tokens become about 13,000, and the instruction prompt about 2,600. The team revisits `max_tokens` along with its cost model.

**Photo.** Per-image limits go from 1,568 to 2,576 pixels on the long edge and from 1,568 to 4,784 visual tokens. A 2,000×1,500 image consumes about 2.5 times the tokens it did before, so the image line is multiplied by 2.5.

**Caching.** Prompt caching requires a minimum prompt length. On Claude Haiku 4.5 that minimum is 4,096 tokens, so the instruction prompt was too short. On Claude Sonnet 5.6 it is 512 tokens, and the prompt now qualifies. For comparison, Claude Sonnet 5, Claude Sonnet 4.6, Claude Sonnet 4.5 and Claude Sonnet 4 require 1,024.

**Long conversations.** Claude Sonnet 5.6 offers a bigger context window and output limit than Claude Haiku 4.5. It also keeps thinking from earlier turns in context, where it is billed as input, so multi-turn sessions can cost more than the text growth alone suggests.

**Measurement.** The number of tokens that the API adds for the system prompt and tools can differ on Claude Sonnet 5.6. The team finishes by sending several complete production-style requests to both models and comparing the token usage.